**Knowing what the API was actually given**

On Claude Mythos 5.2 and other preserved-thinking models, the API ties each `thinking` block to the conversation that produced it and drops the reasoning, or fails the request, when earlier content was edited. Locating the edit requires the real traffic: several normal conversations, with no request omitted or reordered, and each JSON body unchanged from what went over the wire. This record is called a request capture. A harness lacking one should gain it before any fix is attempted, since the rest of the migration is measured with it.